A ticket at an insurance software shop reads "make the damage estimate non-blocking," because the estimate tool takes minutes and Claude can't continue until it returns. A Python developer closes it by adopting `AsyncAnthropic` and `@beta_async_tool`, and testers reopen it the next day: Claude still sits idle during the estimate.

The names are similar, but the features are unrelated. `AsyncAnthropic` and `@beta_async_tool` concern async functions in the application's own Python code. Async tools on the Claude Messages API are about when a tool's result is sent to Claude.

What the ticket needs is the second one. The application answers the estimate call immediately with a running result:

```json
{ "type": "tool_result", "tool_use_id": "toolu_01", "content": "Estimate started.", "status": "running" }
```

It also declares `{ "type": "wait_20261101", "name": "wait" }` in `tools` and sends another `tool_result` for `toolu_01` when the estimate is ready.